`source`, a field on each plugin marketplace object in the Plugins API for Claude Enterprise organizations, tells where the marketplace's Plugins come from. The value `manual` means they are uploaded. The values `github`, `gitlab` and `public_git` mean they are synchronized from the Git repository that the owner connected. A marketplace of that synchronized kind accepts no uploads. The field appears in responses from `GET /v1/organizations/plugin_marketplaces`.